"Where exactly would an AI coding tool help us?" a finance director asked before signing off on a budget for her company's developers. She had heard general claims about speed and wanted named problems that another team said the tool had addressed.

One answer comes from the description of a Code w/ Claude 2026 session on Base44, a company that went from one engineer to hyper-growth. It credits Claude Code with keeping the Base44 team moving through three different bottlenecks. The first was ramping new engineers. The second was compressing the experiment-and-validate cycle. The third was keeping the lights on as the surface area grew.

These are the session description's claims about Base44. The talk, titled "From one person to 80: Scaling a hypergrowth engineering org with Claude Code," covers the patterns at each phase, and the director can compare the three bottlenecks with her own team's trouble spots.